# Decision guide: turning off claude.ai connectors in Claude Code

A claude.ai connector is an MCP server added in claude.ai and made available in Claude Code sessions. In terminal, VS Code, JetBrains and Agent SDK sessions, Claude Code fetches connectors from claude.ai itself. The control to pick depends on how many connectors should go away and for how long.

**All fetched connectors, as a saved setting.** Put `disableClaudeAiConnectors` in any settings scope:

```json
{
  "disableClaudeAiConnectors": true
}
```

**All fetched connectors, for one shell session.** Set an environment variable instead. The effect matches the setting but is limited to the current shell session:

```bash
ENABLE_CLAUDEAI_MCP_SERVERS=false claude
```

**Specific connectors.** Add each unwanted connector to the `deniedMcpServers` list, and the rest keep working.

**One connector in one project.** Run `/mcp` and toggle it on or off. The toggle works on any connector that Claude Code fetches, and it affects only the current project.

Two kinds of session behave differently, because something other than Claude Code delivers their connectors.

- **Cloud sessions:** the cloud host passes connectors in, and those stay on when `disableClaudeAiConnectors` is `true`.
- **Desktop app local and SSH sessions:** `disableClaudeAiConnectors` counts only when it comes from the managed settings that reach the session, and it needs Claude Desktop v6.6395.0 or later. Even then, some connectors that Anthropic adds with no sign-in remain available. Claude Docs is one of them.